# Decision guide: which Anthropic policy answers a research participant's question?

Two documents govern participation in Anthropic research studies, surveys, and interviews such as Anthropic Interviewer: the main Anthropic Privacy Policy and the Supplemental Anthropic Interviewer Privacy Policy. They are meant to be read side by side. The supplement adds to the main policy on the matters it addresses, so both apply. Use the cases below to decide where to look.

**You want to know who may receive your data.** Read both. The supplement says that Study Participation Data (your responses plus associated study metadata, account data, and participation metadata) may go to the categories of recipients in the main policy, found under "How We Disclose Personal Data" / "Recipients". It adds that, to support open research and inform public understanding, Anthropic may share the data with select third parties such as external researchers or journalists.

**A capitalized term has no definition in the supplement.** Go to the main Privacy Policy, whose definition carries over.

**You want to know how long data is kept.** Retention is covered in the main Privacy Policy.

**Your question is about international data transfers.** The supplement points to the main Privacy Policy for this as well.

**You need contact details.** The main Privacy Policy explains how to reach Anthropic, including its Data Protection Officer.

**You want to learn or use your rights.** The main Privacy Policy describes the rights and how to exercise them, and you can submit your request by emailing Anthropic.